`stop.set()` is the shutdown signal in Anthropic's Python loop for async tools on the Claude Messages API, the feature for answering a slow tool call as running and sending its result later. `stop` is a `threading.Event` shared by the background work, and the `finally` block sets it just before shutting down the thread pool:

```python
stop = threading.Event()
executor = futures.ThreadPoolExecutor()

try:
    run_loop()  # the request loop
finally:
    stop.set()
    executor.shutdown(wait=False, cancel_futures=True)
```

The signal works only if every slow tool stops when the event is set, including any child processes it launched. Give each tool a time limit of its own too, so that every call ends.